# Tabletop drill: the weekend the writes stopped

A facilitator reads each card aloud, and the team answers before the card is turned over. The scenario is a Cloud Storage bucket used as customer-owned storage for Enterprise Frontier Safeguards (EFS, in beta), which holds a workspace's Sealed Safety Data.

**Card 1. It is Monday. No email has come from Anthropic and the bucket's status looks normal. Is the bucket working?**
Unknown. Neither an email nor the status is a dependable warning. Look for new objects under `slab/`.

**Card 2. The newest object dates from Saturday evening. Who hears first?**
Tell the Anthropic account team as soon as you can, and start restoring the bucket.

**Card 3. How much time remains?**
Count from each request. Anthropic retries failed writes, but you need to restore the bucket within about 46 hours and keep each workspace on it, or you can lose the data. By about 72 hours the retries end and Anthropic deletes the data. It can't be recovered, and it doesn't go to Anthropic-managed storage.

**Card 4. A colleague changed a grant on Saturday.**
Apply again with the same values, and check that the plan destroys nothing. Changed settings get the same treatment.

**Card 5. Instead, a custom role was deleted.**
Run `gcloud iam roles undelete` within 7 days. An apply doesn't bring the role back.

**Card 6. Instead, a key version was disabled and scheduled for destruction.**
Run `restore` first, then `gcloud kms keys versions enable`. A version that is only disabled needs just the `enable` command.

**Card 7. The cause matches none of these.**
Contact the Anthropic account team.